An engineer at a fitness studio only cares when people enter or leave a video class, so she plans an event-handler class with two methods. A colleague warns her that two will not be enough.

The colleague is right. The Zoom plugin's session join example (anthropics/knowledge-work-plugins) notes that `IZoomVideoSDKDelegate`, the callback interface of the Zoom Video SDK on Windows, has more than 80 pure virtual methods. A delegate class must implement every one of them, and an empty body counts. She can write real logic for `onUserJoin` and `onUserLeave`, then stub out the rest as the example does for events it ignores:

```cpp
void onProxyDetectComplete() override {}
void onHostAskUnmute() override {}
void onCameraListChanged() override {}
```

These three lines are only a sample; all remaining methods need the same treatment.